**Why the account's use matters for access levels**

A security engineer at an online ticket seller is applying for an Anthropic program for his team's in-house tooling. To save effort, he plans to link the AWS account that also runs the public support bot, and to click through whatever the setup asks.

One question deserves attention. When you link an AWS account or a Google Cloud project in Anthropic's Verification Portal, it can ask whether the account is for **Internal use** or **Customer use**, and some access levels work only with **Internal use**. That answer covers assistants, coding help, or data analysis for you or your team. A public support bot is **Customer use**.

Companies with both uses keep them in separate accounts. The engineer therefore links an AWS account that holds only the team's tooling and answers **Internal use** for it.